**Q: We offer both an MCP server and some skills, and I keep stumbling when I explain why a customer would want the pair. How should I frame it?**

Anthropic's "The Complete Guide to Building Skills for Claude" advises highlighting the "MCP + skills" story when positioning a skill. Its example pitch reads: "Our MCP server gives Claude access to your Linear projects. Our skills teach Claude your team's sprint planning workflow. Together, they enable AI-powered project management."

Each sentence in that pitch has one job. The first assigns access to the MCP server, the second assigns the team's workflow to the skills, and the third names what the two enable in combination.